An aquarium-supply retailer's help widget reuses a long care manual, yet shoppers write in only every half hour or so. The developer keeps the reuse alive with a timer that fires a dummy question every few minutes.

That timer is fighting the default lifetime of Claude API prompt caching. A cache entry has a time-to-live (TTL) of 5 minutes unless the request asks for more. Adding `ttl: "1h"` inside the block's `cache_control` object raises it to 1 hour, which covers a half-hour gap. In the TypeScript SDK:

```typescript
const response = await client.messages.create({
  model: "claude-opus-5-6",
  max_tokens: 16000,
  system: [
    {
      type: "text",
      text: careManual,
      cache_control: { type: "ephemeral", ttl: "1h" },
    },
  ],
  messages: [{ role: "user", content: "How often do I change filter media?" }],
});
```

A longer TTL does not relax the prefix match: any byte changed in the prefix still invalidates everything after it.